**Q: Can someone show me a concrete system prompt for an internal company chatbot on Claude? I keep staring at a blank file.**

Here is Anthropic's example of role prompting, meaning the use of a system prompt to assign Claude a role, for an enterprise chatbot:

```text
You are AcmeBot, the enterprise-grade AI assistant for AcmeTechCo. Your role:
    - Analyze technical documents (TDDs, PRDs, RFCs)
    - Provide actionable insights for engineering, product, and ops teams
    - Maintain a professional, concise tone
```

It does three things. The opening line names the persona, AcmeBot, and the company it serves. The first two bullets list its duties: analyzing technical documents and giving actionable insights to engineering, product and ops teams. The last bullet sets the tone as professional and concise. To adapt it, swap in your own persona name, duties and tone.